The Reprise plugin, offered on the Claude marketplace for building product tours and live sales demos, includes six clone request tools. Each one has a name starting with `clone_request_`, which places it within the plugin's wider group of tools prefixed `clone_`. The marketplace listing gives the six names in this order:

```
clone_request_analyze
clone_request_content
clone_request_content_write
clone_request_get
clone_request_search
clone_request_set_active
```